**`/chat/channels/{channelId}/members` under Zoom's Chat Channels tag**

`/chat/channels/{channelId}/members` manages channel membership under the Chat Channels tag of the Zoom Team Chat API: GET lists members, POST invites them and DELETE batch removes them. Subpaths remove one member, or list, invite and remove group members. The Zoom plugin's Team Chat reference in anthropics/knowledge-work-plugins lists them as follows:

```
GET    /chat/channels/{channelId}/members                    listUserLevelChannelMembers
POST   /chat/channels/{channelId}/members                    InviteUserLevelChannelMembers
DELETE /chat/channels/{channelId}/members                    batchRemoveChannelMembers
DELETE /chat/channels/{channelId}/members/{identifier}       removeAUserLevelChannelMember
GET    /chat/channels/{channelId}/members/groups             listChannelMembersGroups
POST   /chat/channels/{channelId}/members/groups             inviteChannelMembersGroups
DELETE /chat/channels/{channelId}/members/groups/{groupId}   removeAMemberGroup
```